# Briefing for Supervising Attorneys: What `research-start` Gives Your Students

**Subject:** the `research-start` skill in the legal-clinic plugin, published in Anthropic's GitHub repository anthropics/claude-for-legal.

**The teaching position.** The skill's motto is "Roadmap, Not Research." Students get unverified leads, not finished research, and the skill presents that choice as a pedagogical safeguard as well as an ethical one. By its account, students still learn to research; what changes is that they begin from a better place.

**Your uploads come first.** Step 0 instructs Claude to read the clinic's seed documents before it builds anything. These are the files that you, as supervising attorney, uploaded at cold-start, such as the handbook, filing guides, local court rules, intake forms, example case files and prior memos. The skill gives them priority on the grounds that they are pre-vetted and specific to the jurisdiction, and it asserts that they "will beat any Westlaw query on the first 20 minutes of a student's research."

**What happens when the collection is small.** The clinic's configuration file, `~/.claude/plugins/config/claude-for-legal/legal-clinic/CLAUDE.md`, has a `## Seed documents` section that can carry a `LIMITED DATA` flag. With that flag set, Claude is to add a single-line note to the roadmap. The note tells the student that the clinic holds fewer than 10 seed documents, that the professor's precedent bank is thin, and that the student should rely more heavily on primary sources and flag for the supervisor whatever is missing.

**How secondary sources are presented.** The roadmap points to state practice guides (with a prompt to check the clinic library), relevant CLE materials, and law review notes where the specific issue is contested. Students are told that these serve to build the framework before turning to primary sources and are not for citing.